A hotel concierge chatbot is being sunset, and its developer wants a clear test for when Anthropic's access to the company's Amazon S3 bucket may be removed. The workspace used that bucket as customer-owned storage under Enterprise Frontier Safeguards (EFS), a beta feature.

The test has two parts, and both must pass. First, everything in the bucket is past the retention period. Second, the bucket has disappeared from **Storage destinations**, a list on the Data retention page of the Claude Console that is shown with **Organization** selected at the top. Until then, the bucket and Anthropic's access both remain.

An identical rule would apply if the chatbot were moving to a new bucket instead of shutting down. An empty bucket is the wrong signal to wait for, because some objects are still in it after both conditions are met.